Because the Claude add-ins for Excel, PowerPoint, Word, and Outlook export telemetry straight from users' browsers, a custom OpenTelemetry collector has to handle cross-origin (CORS) requests at two points. On the `OPTIONS` preflight, `Access-Control-Allow-Headers` needs to cover `Content-Type` and each header you have configured, `Authorization` for example. On both the preflight and the `POST` response, the same `Access-Control-Allow-Origin` header is required. The origin it must cover is the Claude for M365 task pane, `https://pivot.claude.ai`.